**Q: I'm new to investing and have a BiggerPockets account without Pro. Can I still look things up from their forums through Claude?**

Yes, you can. The BiggerPockets plugin for Claude lets you search BiggerPockets' library of forum discussions and blog articles, and this content search is available to all BiggerPockets members. You search in natural language, so an ordinarily worded question works as a query. Sign in with your BiggerPockets account to connect. Only the plugin's deal calculators require BiggerPockets Pro or an active free Pro trial.